**Q: Since CI in anthropics/claude-code-playground scans for secrets, I assume I can skip hunting for leaked keys by hand?**

That assumption is wrong. CI (the repository's automated checks) does run a secret scan, but the pre-flight checklist in `_template/PREFLIGHT.md` tells contributors to check anyway, and it names screenshots and transcripts as places to include in that check. The item forbids secrets, tokens, API keys, credentials and internal email addresses in an entry. Before opening a pull request, look through the code and also through every image and session transcript that ships with the entry. An API key visible in a terminal screenshot, or an internal email address inside a transcript, breaks the rule just as a key in a code file does.